**How to handle a terminology mismatch when filling a pitch deck template**

The Pitch Agent plugin in Anthropic's financial-services repository includes a pitch-deck skill. One of its reference files, `slide-templates.md`, titled Content Mapping Reference, explains how to map source data onto the parts of a pitch deck template. Among the mismatches it covers is the case where the template calls something by one name and the supporting documents call it by another. It sets out four steps for resolving this.

1. Identify the term the template uses and the term the supporting documents use.
2. Confirm that the two terms refer to the same concept.
3. Write the output in the template's terminology.
4. Add a footnote if clarification is needed.

The third step matches a wider set of rules that the Content Mapping Reference gives for adapting to any particular template. The first rule is to follow the template, so when its section names differ, the template's names are the ones to use. The second is to match the template's style by keeping its existing fonts, colors and bullet styles. The third is to preserve its structure, which means not rearranging sections unless necessary. The fourth is to respect its spacing, so that content fits the designated areas without overflow.

Terminology is one of four kinds of mismatch the file addresses. The others are a template that needs more data than is available, data that exceeds what the template can hold, and data in a format the template does not expect. For missing data, the file says not to fabricate figures or make unsupported estimates.